An engineer on a company's internal tools team is building a Claude Code mod, which the company installs through managed settings. She wants it to inspect screenshots and documents that colleagues attach to their prompts, and to greet each colleague according to how they are signed in.

Claude Code 2.1.299 added two APIs for mods installed by managed settings. The first, `$.prompt.media`, lets a `prompt.submit` hook read the bytes of an image or document attached to the prompt. The second, `$.session.identity()`, reports how the session is signed in. It also gives the session's organization and email, but only when the managed `forceLoginOrgUUID` setting lists that organization. For her greeting to use an email address, her company's organization has to appear there. Both APIs are described as being for mods that managed settings install.